**Building a single entry for a beta batch**

*My loop turns database rows into Claude batch requests in Go. Now the batch needs a beta feature. I believed the individual entries stay as they are and only the top-level params change. Right?*

The entries change too. On `client.Beta.Messages.Batches` in the Claude Go SDK, each request is a `BetaMessageBatchNewParamsRequest`, and its parameters are a `BetaMessageBatchNewParamsRequestParams`. Inside those parameters, `Messages` holds `BetaMessageParam` values instead of `MessageParam` values.

```go
req := anthropic.BetaMessageBatchNewParamsRequest{
    CustomID: "row-1",
    Params: anthropic.BetaMessageBatchNewParamsRequestParams{
        Model:     "claude-opus-5-6",
        MaxTokens: 16000,
        Messages:  msgs, // []anthropic.BetaMessageParam
    },
}
```

Update your loop at all three levels: the request type, the params type and the message element type. Keep a distinct `CustomID` per row, since batch results arrive in any order.